**The environment variable advised for Python MCP servers**

A plugin author whose Model Context Protocol (MCP) server is written in Python can have Claude Code launch it as a module, using `"command": "python"` with `"args": ["-m", "my_mcp_server"]`. One extra setting is recommended for such servers in the `env` object:

```json
"env": {
  "PYTHONUNBUFFERED": "1"
}
```

This advice appears among the best practices for the stdio server type, where the server is a local process communicating over stdin/stdout, in the mcp-integration reference of the plugin-dev plugin.